**Anthropic.Vertex (Anthropic C# SDK)**

Anthropic.Vertex is the package in the Anthropic C# SDK for using Claude through Vertex AI. Its client class is `AnthropicVertexClient`. The Vertex provider first shipped in version 0.0.1, released on 2026-02-12. Later releases extended it, for example with the US multi-region endpoint in 0.2.0 (2026-04-03) and token counting in 1.1.0 (2026-12-18).